**Q: I thought the Claude Ultra plan meant I'd never be cut off, yet I've reached a limit in Claude Code. How do I keep working?**

Ultra still has limits: a general weekly limit and a separate weekly limit for Fable. Once you reach either one, there are three ways forward. Enable usage credits to continue using Claude with your Ultra plan past the general weekly limit or the Fable weekly limit. Switch to a Claude Console account and purchase API usage credits, which suits intensive coding sprints. Or wait until your usage limits reset. The monthly API credits bundled with Ultra won't help in this situation, because they can't be used in Claude Code or the Claude apps, including for usage credits.